`oidc.use_proxy: true` is the Claude apps gateway setting for a pod that reaches the identity provider (IdP) only through a forward proxy. It addresses one cause of an OIDC discovery error at boot. On gateway versions before v2.1.227, give the pod a direct route to each of the IdP's endpoints instead. The setting doesn't cover every network: if the pod also can't resolve the IdP's hostname, or the proxy refuses `CONNECT` to an IP address, the proxy-only egress setup applies, and it requires v2.1.277 or later.